**Minimum bookkeeping for background tool calls?**

*I tend to over-engineer. How little state does Anthropic's Python async tool loop for the Claude Messages API get away with, and why two dicts?*

Four objects track its background calls:

```python
executor = futures.ThreadPoolExecutor()
running: dict[str, futures.Future[str]] = {}
packages: dict[str, str] = {}
stop = threading.Event()
```

The `executor` runs the slow `run_tests` tool in threads, and `stop` is the event that makes a test run quit when it is set. Both dicts use the call's `tool_use_id` as the key: `running` maps it to the future, and `packages` maps it to the name of the package under test. The second dict exists for unhappy endings. When a call fails or you stop it, the package name goes into the result.